**`id`, `created_at` and `updated_at` on a session resource**

The `id` field in the example response of Get Session Resource, a Managed Agents beta endpoint of the Claude API, starts with the prefix `sesrsc_`. The fields `created_at` and `updated_at` hold timestamps, and both have the same value in this GitHub repository example:

```json
"id": "sesrsc_011CZkZCKr6eXym1gWMPdQiu",
"created_at": "2026-03-15T10:00:00Z",
"updated_at": "2026-03-15T10:00:00Z"
```